**For the support-staff side of Zoom Cobrowse, am I right that npm isn't a general option and only applies if we bring our own PIN?**

Correct. The agent role in the Zoom Cobrowse SDK, identified by `role_type` 2, is the support staff member who views or assists the customer. It has two integration routes. One is an iframe, delivered through CDN. The other is npm, and npm is available only in BYOP mode, which stands for Bring Your Own PIN. Outside BYOP, the iframe is the route for agents. The zoom-cobrowse-sdk skill in Anthropic's knowledge-work-plugins Zoom plugin lists the agent integration as "Iframe (CDN) or npm (BYOP only)".